**Q: Half our team builds on AWS and the other half on Google Cloud. I'd been telling everyone that Managed Agents outcomes only work on Anthropic's own API. Was I right?**

No, there are three places to use them. Outcomes, the Claude Managed Agents feature in which a session iterates toward a defined result that a grader checks against a rubric, are offered on:

* the Claude API
* Claude Platform on AWS
* Claude Models on Google Cloud (Anthropic managed)

Your AWS colleagues can reach outcomes through Claude Platform on AWS, and the Google Cloud group can use the Anthropic managed offering there. The status is beta on all three platforms, including the Claude API itself, and the required beta header is `managed-agents-2026-04-01`.